In Claude Agent SDK structured outputs, the JSON Schema that the developer supplies serves as the standard for checking the agent's answer. JSON Schema is a format for describing the structure of JSON data. The SDK validates the agent's output against it, and when the output doesn't match, the SDK re-prompts the agent. These retries are limited. When no valid output is produced within the retry limit, the result is an error and contains no structured data, so application code has to handle that outcome.